**I'm looking at PrivCo Data for Claude and I assumed it's just a company name lookup. Does it do anything beyond finding companies?**

It does more than that. PrivCo Data, a plugin in the Claude marketplace for PrivCo private-company intelligence, ships 17 MCP tools, which are tools Claude calls through an MCP server. Company search is only one of four kinds of search they cover: the others are people search, funding search and deal search. Apart from searching, the tools also cover profiles, financials and contacts. A skill included in the same plugin teaches Claude the filter semantics and workflows for these tools.